**Declines caused by an unsupported payment method at Anthropic**

A payment for Claude will probably be declined if it uses a method that Anthropic does not support. When troubleshooting a decline, a customer should therefore confirm the method is an accepted one: a credit card, a debit card or, for an API account on monthly invoicing, an ACH bank transfer. The category Anthropic rules out is third-party payment processors, with PayPal and Venmo as examples.